**Q: I only have Shopify connected. That's enough for marketing-monday, isn't it?**

Yes. Any one of the PayPal, Shopify, or HubSpot connectors is enough to run the marketing-monday skill, the weekly growth briefing in Anthropic's Small Business plugin. A connector is a link between Claude and one of your business tools. Six other connectors each add a layer when present: Apollo, Clay, Mailchimp, Square, Stripe, and TikTok Ads. The skill also works with nothing connected, in which case CSV exports and pasted reviews go in as the data. The competitor scan runs web-native and needs no connector at all.